A developer building an automated code-review bot uses raw HTTP to call several Claude API endpoints for agents, tunnels and memory. He wants to know which header each group of paths needs, and whether sending it once is enough.

Some beta (experimental) APIs are scoped to particular endpoints and require their own `anthropic-beta` value on every request:

| Endpoints | Beta header |
| --- | --- |
| `/v1/agents`, `/v1/sessions`, `/v1/environments` | `managed-agents-2026-04-01` |
| `/v1/tunnels` | `mcp-tunnels-2026-06-22` |
| `/v1/memory_stores` and sub-resources | `agent-memory-2026-07-22` |

The first row covers Claude Managed Agents, the second MCP tunnels, and the third memory stores. Each call his bot makes to `/v1/sessions` therefore includes:

```http
anthropic-beta: managed-agents-2026-04-01
```

One platform differs: Claude Managed Agents for Amazon Bedrock uses `managed-agents-2026-04-01` on memory store endpoints.